**Q: How do I keep what a customer has typed from disappearing if the page reloads around a co-browsing help session?**

A: Save a draft in the browser before assistance begins, then restore it on reload. That is the "Progress Preservation" practice in the Form Completion Assistant use case of the partner-built Zoom plugin:

```javascript
// Save form state before assistance
function saveFormState() {
  const formData = new FormData(document.getElementById("loan-application"));
  localStorage.setItem("form_draft", JSON.stringify(Object.fromEntries(formData)));
}

// Restore on page reload
function restoreFormState() {
  const saved = localStorage.getItem("form_draft");
  if (saved) {
    const data = JSON.parse(saved);
    Object.entries(data).forEach(([name, value]) => {
      const field = document.querySelector(`[name="${name}"]`);
      if (field) field.value = value;
    });
  }
}
```

`saveFormState` builds a `FormData` from the form and stores it as JSON under the key `form_draft`. `restoreFormState` parses that draft, finds each field by its `name` attribute, and sets it back to its saved value.